The headers `files-api-2025-04-14` (Files API) and `skills-2025-10-02` (Skills API) date from when these Claude Platform APIs were in beta. Both APIs are now out of beta and need no beta header. Sending the old values does not break a request, but the response comes back in the old beta shape. Separately, `files.list` filtered by `scope_id` needs the Managed Agents header `managed-agents-2026-04-01`.